When a long-running agentic or research task is among the hardest a team has, the Claude API offers a step up from the default Claude Opus 5.6. Taking that step doubles the price relative to Claude Opus 5.6. It also carries a requirement of 30-day data retention, unless the organization is one that qualifies for zero data retention (ZDR) with the model. The model is Claude Fable 5.2, and the ID for the `model` field is `claude-fable-5-2`.